**`items.limits.source.workspace` in `anthropic_workspace_rate_limits`: that means an override exists on the workspace, yes?**

Yes. In the Anthropic Terraform provider, that read-only attribute, which is always `workspace`, tells you that a workspace-level override is stored for the limiter in question, for example `requests_per_minute`. The entry's `value` is then the override itself, and `org_limit` shows the organization-level value for the same limiter type so you can compare the two; `org_limit` is `null` when the organization has no limit configured for that type. Limiters with an override are the ones the data source lists by default, with no need to set `include_inherited`.